**I'm a new owner on our Team plan. Where do I turn off the Claude phone apps for everybody, and how fast does it kick in?**

The control is the Mobile app restriction setting, available on Team and Enterprise plans:

1. Open Organization settings > Capabilities > Claude mobile apps.
2. Under Mobile app restriction, pick an option: No restriction, Block unmanaged apps, or Block all mobile apps.
3. Confirm the change if you're adding a restriction or tightening an existing one.

"Everybody" includes you, since the choice covers every user in the organization, owners among them. Give it as long as 15 minutes to take effect. Some things that were already open, such as a voice call in progress, can keep going past that point.